A clinic director considering AI drafting asks whether choosing a relaxed level of oversight would let a student's motion reach the courthouse unseen by any lawyer. Under the `/legal-clinic:draft` skill in Anthropic's claude-for-legal repository, it would not: court filings always route through supervision before filing, whichever supervision style the clinic chose.

The skill treats filing a document with a court or agency as a consequential action. The gate is the supervision workflow in the `## Supervision style` section of the clinic's configuration file:

```
~/.claude/plugins/config/claude-for-legal/legal-clinic/CLAUDE.md
```

That gate is reinforced by the Part 0 role check, which confirms that a licensed supervising attorney owns the clinic setup. The director's choice of style changes how drafts are routed and labeled, but a court filing still goes through supervision first.